A software agency separates its Claude API projects into three workspaces: a real-estate chatbot, a recipe app and a staging area. A developer sees records of Anthropic staff views for the chatbot's workspace only, and she reports that nobody has ever looked at content from the other two.

Her conclusion depends on how Access Transparency was turned on. This Claude Platform capability records human views by Anthropic personnel as `anthropic_access` activities in the Compliance API Activity Feed. When Anthropic enables it at the organization level, it covers all workspaces. When it is on for only some workspaces, the remaining ones get no records at all, so their silence is not evidence either way. She should establish which case applies before sending the report. If the agency wants all three workspaces covered, it can ask its Anthropic account representative about organization-level enablement.